**I'm new to plugins. Analytics Agent lists something called "ask" under what's included. What is it, and when would it apply?**

In the Analytics Agent plugin from the Claude marketplace, "ask" is the name of an included skill. Its job is to get a number from data and show how that number was calculated, with the answer presented as a card. The skill is meant for questions that need a number from a warehouse, a database, a CSV file or a SQLite file. Its description gives totals, rates and trends as examples, along with the question "how do we calculate this?". A request for total sales in a CSV file would fit, and so would a question about how your team works out a particular rate.